# Pre-launch checklist: before agents on a self-hosted Claude Managed Agents server go online

Work through these items in order before enabling `web_search` (web searches) and `web_fetch` (page reads) on a self-hosted Claude Managed Agents server.

- [ ] **Access is granted.** Self-hosted Claude Managed Agents is requested through your Anthropic account team.
- [ ] **The outbound text is understood.** With web tools on, text from a session can leave inside search queries and fetched URLs. It can reach the search service that your inference provider uses and the sites that an agent reads.
- [ ] **The provider supports the tools.** Confirm that your inference provider supports each web tool that you need.
- [ ] **The gateway owner has answered.** This item applies only if requests pass through a model gateway. Its owner should confirm that both tool definitions are forwarded unchanged to a provider that runs them. A gateway that rejects them makes every turn fail for agents with the default toolset.
- [ ] **The setting is in the YAML settings file.**

  ```yaml
  web_tools:
    enabled: true
  ```

- [ ] **The change is applied.** Editing the settings file is followed by a separate step, applying the change.
- [ ] **Agent definitions are reviewed.** After the tools are on, what an agent can read is decided by that agent's own web search and web fetch restrictions, the same way it is on the hosted service. Read those restrictions for each agent that will use the web.